An accounts payable clerk at a publishing house needs the past several invoices for the company's Claude Team plan. The organization owner who usually downloads them is on holiday, and searching the shared finance inbox for "Claude bill" has turned up nothing useful.

The invoices are probably in that inbox already, provided it is one of the organization's billing email addresses. All Team plan invoices are automatically emailed to the billing email address or addresses, so nobody has to request each one.

To find earlier invoice emails, the clerk searches for the subject line:

```
Your receipt from Anthropic
```

If the finance inbox isn't a billing address, it can be added for future invoices by contacting Anthropic's Support team. An organization Owner must authorize the change, and the account Owner must be copied on a request for additional recipients.